**Q: Suppose I ask Zapia to find a shop or service close to me. How does it actually put me in touch with them?**

Zapia, BrainLogic's AI assistant for Latin America, offers local business search, so users can ask it to find nearby businesses or services. To answer, Claude uses a database belonging to BrainLogic that holds millions of Latin American business WhatsApp numbers, and it connects the user with the business directly. This suits the region's habits: Anthropic's case study on Zapia notes that Latin American buyers message sellers directly on WhatsApp to ask questions and negotiate purchases.